**After scoring my assumptions for risk, what results mean I need to go back and rethink the idea itself?**

The Skill 9 Meta-Framework in the Bio-Research plugin's scientific-problem-selection skill lists two red flags from risk assessment (Skill 2), where each assumption is scored from 1 to 5 for risk. Both send you back to Skill 1, ideation. The first is having risk-5 assumptions more than 2 years out, in which case you reframe the problem. The second is having more than 3 assumptions scored risk 4-5, in which case you simplify or change your approach.